Driving and monitoring a work queue is a need specific to self-hosted environments on Claude Platform, a beta resource. The Anthropic CLI (`ant`) covers it with two command groups, each offering two actions. `stats` and `stop` belong to `ant beta:environments:work`, and `poll` and `run` belong to `ant beta:worker`.

```
ant beta:environments:work stats/stop
ant beta:worker poll/run
```

The slash in these lines separates alternative actions; a command uses one of them.